A C# point-of-sale add-on for bookshops should show which shops Anthropic has limited, but the data never arrives. The developer double-checks from the terminal with `ant beta:user-profiles` and sees the same gap, though neither path sets a header by hand.

Some releases of the beta namespace in the Claude API SDKs and CLI add a user profiles beta to the `anthropic-beta` header on their own. That beta drops `enforcement_status` and `enforcement_actions`, the restriction and ban fields, from each user profile, the record for an end customer. Use the non-beta namespace:

| Client | Replace | With |
| --- | --- | --- |
| C#, Go | `client.Beta.UserProfiles` | `client.UserProfiles` |
| CLI | `ant beta:user-profiles` | `ant user-profiles` |
| Python | `client.beta.user_profiles` | `client.user_profiles` |
| TypeScript | `client.beta.userProfiles` | `client.userProfiles` |